**Running console-configured scripts from Claude Code in the terminal**

An organization that manages Claude Code in the terminal from the Enterprise Admin Console can have Claude Code run helper scripts set in that console, and each one is checked before it runs. The checks differ by platform: file control on macOS and Linux, file location on Windows. Two scripts are covered. The one found on the console's **Connection** page is the **Helper script**, and the one found on its **Telemetry & updates** page is the **OTLP headers helper script**.